**Where will Safety Cases show up if the setting says "Not copied to your storage"?**

*I assumed the Sealed Safety Data bucket would collect them anyway.*

That assumption is wrong. In a Claude Platform workspace with Enterprise Frontier Safeguards (EFS, beta), **Sealed Safety Data storage** only controls encrypted data that your team can't read. Safety Cases, which Anthropic sends for your organization to review, follow the **Safety Case and Transcript storage** setting.

With that setting at **Not copied to your storage**, your team receives Safety Cases only if the organization has access to the Safety Cases API. Lacking that access, select a bucket for the setting on the Data retention page of the Claude Console. You can do so during EFS setup or at any later point.